**Q: I have write access. Can I close findings by ID so the Claude Approvals check stops holding my PR?**

Write access alone isn't enough. The `findings` list in the Claude Approvals policy file (`.claude/approvals.yml`) also has to name you. If it does, `@claude approvals resolve <ids>` can close the findings with those IDs. Post a new comment with the command alone on the first line, giving between one and eight finding IDs:

```
@claude approvals resolve f-1a2b3c4d
```

If the `findings` list doesn't name you and the check reads **Held by Code Review's findings**, fix the findings that Code Review posted on the pull request and push.